**Our shop is looking at the Claude for Manufacturing plugin, and my boss wants to know which of our software it actually plugs into. Is there a list?**

There is, and it has four names on it: Autodesk Fusion, Infor, Microsoft 365 and Oracle NetSuite. Claude for Manufacturing, the plugin Anthropic launched on November 12, 2026, works from a manufacturer's own records through connectors to those four systems. Through Fusion, Claude generates variations from an existing design model. Through Infor, it looks up purchase orders and stock. Microsoft 365 gives it shared folders and inboxes, and NetSuite supplies orders, inventory, production steps and job costs for quotes.